An error response does not mean that a read went unrecorded. Picture a request for Security posture results that has a valid key, a sufficient scope, a valid `anthropic-version` header and no query parameter, and that then comes back as a 503 with the error code `posture_evaluation_failed`. With a parent-organization key, or a single-organization key on Claude Enterprise, the Compliance API records this failed attempt the same way as a success: as one `compliance_api_accessed` activity.